**Once a request lands inside my network through a Claude Platform MCP tunnel, does cloudflared call my MCP server directly?**

It doesn't. cloudflared, the tunnel connector, passes the traffic to the proxy on `localhost:8080`. The proxy is Anthropic's routing component, and it does three things with the request:

1. It terminates inner TLS, the encrypted session that began at Anthropic's back end.
2. It validates that the upstream IP falls within an allowed range.
3. It routes the request to the upstream MCP server, meaning the server in your private network that should handle it.

The server's response goes back to the proxy and follows the same path in reverse to Anthropic. MCP tunnels on Claude Platform are a research preview feature that requires requesting access.